Not every edit to a Claude Tag Bundle can be automated. With certain Bundles, the on-call Bundle among them, a new instruction text, repository, plugin, credential, or domain entry has to be handled by a person in claude.ai, because the Claude Tag API (beta, for Claude Enterprise organizations only) refuses the change. Those five kinds of item are known collectively as the Bundle's contents, and the rules about Bundles that the API can't change are stated in terms of them.